A developer writing a trivia-question generator prototypes with the Python SDK and also keeps a cURL smoke test. She wants to control where requests go and is hunting for a routing field to add to the message body.

On Claude Models on Google Cloud (Google managed), that choice is the endpoint type, and there are three: global, multi-region and regional. With an SDK, she selects one through the region value passed when creating the client:

```python
from anthropic import AnthropicVertex

client = AnthropicVertex(project_id="MY_PROJECT_ID", region="global")
```

The value is `"global"` for the global type, `"us"` or `"eu"` for multi-region, and a region name such as `"us-east5"` for regional.

Her cURL test has no client, so the endpoint type sets two parts of the URL: the host and the `locations` segment. The hosts are `aiplatform.googleapis.com` for global, `aiplatform.us.rep.googleapis.com` or `aiplatform.eu.rep.googleapis.com` for multi-region, and `{region}-aiplatform.googleapis.com` for regional.